**What should we configure so Claude Code checks its work and finds things efficiently in a giant single repo?**

Three of the setup recommendations for very large monorepos in Anthropic's article "The path to an AI-native SDLC" (software development lifecycle) address this. First, each area of the repo should have its own test and lint commands. Second, Claude should be prevented from reading generated and vendored code. Third, the team should add a code intelligence plugin, which lets Claude find symbols without scanning files. These belong to the more careful setup that, according to the article, Claude Code needs as a repo grows larger.